**A work-in-progress plugin that won't show up**

Tomás is writing his first Claude Code plugin in a folder called `my-plugin`. He tried it earlier by starting Claude Code with `--plugin-dir`, and now he wants to see it listed. He runs `claude plugin list` in his shell, and it is nowhere in the output.

A plugin loaded with `--plugin-dir` or `--plugin-url` is a session-only plugin: those flags load it for one session. The list command shows such a plugin when the flag is part of the same command. Tomás puts the flag before the subcommand:

```bash
claude --plugin-dir ./my-plugin plugin list
```

His plugin now appears under the heading `Session-only plugins (--plugin-dir / --plugin-url):`, separate from the plugins he installed from a marketplace. Using `--plugin-url` in the same command places a plugin in that same group.